**I tested an edited conversation on Claude Opus 5.5 without setting `prefix_mismatch_behavior` and got a 200. Can I treat that as the behavior for our account?**

One result can't establish that. The field controls what happens when preserved thinking's prefix check finds that the history before a `thinking` block has changed. With it unset, a request might or might not get the 400. The exceptions to that statement are Claude Opus 5.6, Claude Sonnet 5.6, Claude Fable 5.2, Claude Mythos 5.2 and Claude Mythos 5.1, and Claude Opus 5.5 is not among them.

Your 200 promises nothing about later requests, including requests moved to a new organization or cloud account. Bedrock and Vertex add an account-age rule: the 400 applies to accounts and projects that first used Claude there on or after August 31, 2026.